**Retrospective: dropping keep-alive requests from a Claude Sonnet 5.5 writing tutor**

*Background.* The tutor runs on Claude Sonnet 5.5 through the Claude API. A student submits a paragraph, reads the feedback, rewrites for 10 to 45 minutes, and submits again. Almost nobody is away for over an hour. We launched on the default 5-minute prompt cache and sent keep-alive requests, which are extra requests that refresh the cache during a pause.

*What we misjudged.* We had read that keeping the 5-minute cache warm can cost less on Claude Fable 5.2, Claude Fable 5.1, Claude Opus 5.5 and Claude Sonnet 5.5, and we skipped the conditions. On Opus 5.5 and Sonnet 5.5, when every turn follows a pause of more than 5 minutes and few pauses exceed an hour, the 1-hour duration is the recommended setting. Anthropic measured keep-alive requests at a few percent more than the 1-hour duration with 6-minute pauses, and over 50% more with 45-minute pauses.

*The option we ruled out.* A plain 5-minute cache fits worse still. The any-model rule moves to 1 hour once about 1 gap in 20 falls between 5 minutes and an hour, provided few gaps run longer; guidance that names a model overrides it. That threshold sits above a break-even of about 1 paused turn in 30 on Sonnet 5.5 and Opus 5.5. On Sonnet 5.5 the two settings cost about the same at 1 turn in 20, and 5 minutes cost 54% more at 1 in 10.

*Rollout.* Only new sessions get the 1-hour duration. Switching a live conversation writes its whole prompt once more: in Anthropic's test at 100,000 tokens on Opus 5.5, $0.80 USD against $0.02 USD of input for a cached turn.